The finance team at a furniture retailer keeps its master price lists in one shared folder. Analysts want Claude to look things up there, but they have been copying the files elsewhere first for fear of an accidental edit. In Claude Desktop on third-party (3P), the administrator can mark the folder read-only in the `allowedWorkspaceFolders` managed setting:

```json
[{"path": "/Volumes/Shared/PriceLists", "mode": "ro"}]
```

In a task in the Claude tab, the agent can view and search this folder but cannot modify it, which covers the analysts' work.

The protection is narrower for the team's developer. In Code sessions other than SSH remote sessions, read-only applies to Claude's file tools only and isn't enforced for shell commands, so `ro` alone doesn't stop a shell command from changing a price list.